**`taskBudget.total` and `TaskBudget.Total`: one field, one floor**

`taskBudget.total` is the Java and PHP SDK name, and `TaskBudget.Total` the C# and Go SDK name, for the Claude Messages API field `task_budget.total`. The field holds the number of tokens Claude can spend across an agentic loop under task budgets, a beta feature enabled by the `task-budgets-2026-03-13` header. Whichever spelling a language uses, the API accepts nothing below 20,000 tokens and answers a smaller value with a 400 error. The minimum does not vary by model; it is identical on all supported ones.